One workspace per tenant is the recommended layout for a multitenant product built on Claude's Skills API. Custom Skills (Agent Skills that you upload) are isolated at the workspace level, so a tenant with its own workspace gets hard isolation from all the others. There is a caveat on Claude Platform on AWS and on Claude Models on Google Cloud (Anthropic managed). Access to workspaces there is controlled by the cloud provider's IAM, and you should review how that access works before depending on workspaces for tenant separation.